Intentions, Principles, and Boundaries are the three headings under which a teacher records what they mean to do with AI, what guides them, and which limits they want to hold. Written briefly and honestly, these three sections make up the personal AI value document, the exercise in Lesson 8 of the AI Fluency for K-12 Educators course on Claude Academy.